**"Claude is disabled in this channel"**

This notice, posted in reply to an `@Claude` mention in Slack, means Claude Tag is turned off at one of three levels: the channel, its workspace, or the organization. Fixing it needs the Claude admin, the person who manages the organization's Claude account at claude.ai. A related notice that starts "Claude is off in channels shared across your Slack workspaces" goes to the same admin.